# Worked example: reconciling a month of cost by project and cost code

A Claude Enterprise organization with access to project tags labels its claude.ai projects with a project tag whose key is `cost_code`. It uses the beta grouping in the Usage and Cost Analytics API to group November's cost by `claude_project_id` and `tags.claude_project[cost_code]`. The rows follow, with names substituted for IDs:

| Project | `cost_code` | Cost (USD) |
| --- | --- | --- |
| Market analysis | `CC-4410` | $864 |
| `null` | `null` | $500 |
| Contract review | `CC-4410` | $300 |
| Office move | `null` | $150 |

These sum to $1,814. To verify the figure, repeat the request without either group-by value, here with the Python SDK:

```python
client = anthropic.Anthropic()

rows = client.beta.organization.analytics.cost.list(
    starting_at="2026-11-01T00:00:00Z",
    ending_at="2026-12-01T00:00:00Z",
    limit=1000,
)

for row in rows:
    print(row.cost.amount)
```

One row comes back, totaling the range. Its `amount` is a decimal string in cents. The grouped rows' `amount` values, taken from all pages, should match it except for rounding in the final decimal places.

Removing just one group-by value gives other views. Without `claude_project_id`, there is a total per tag value: $1,164 for `CC-4410` and $650 for `null`. Without `tags.claude_project[cost_code]`, there is a total per project. A project or project tag filter narrows the result to one project or one code.

The $500 row belongs in the sum. Some cost is listed under no project, including part of what each claude.ai Research run costs and most usage from before the organization had reporting by project.

A matching total doesn't close November. A project's or tag value's total for a past month can still change, and no fixed date makes it final. Keep this report and request November again later to compare the rows.